**We ship weekly. I assume every release of our plugin means filling in the directory submission again?**

It doesn't. A plugin listed in Anthropic's directory is updated without resubmitting. After the first submission, you keep the listing current by merging to the tracked branch, the branch of your GitHub repository that the directory follows, as you normally release. The directory picks up each commit and scans it. Once that version is published, the directory serves it to the people who have your plugin.

A merge alone does not reach users, because the scan and publication come first. New versions are published from the developer portal at claude.ai/directory/manage, and the "Update a published plugin" guide covers the steps.